**Does Anthropic see the host and path a session requests?**

Yes: when a Claude Code session sends a request through a self-hosted Agent Proxy, Anthropic learns its host and path, together with the port, scheme, method, content length, and other details. Anthropic also receives a randomly generated ID for the request and is told which features the proxy supports. All of this arrives in the check, the description that the proxy sends to Anthropic ahead of forwarding that one request.